A masked environment variable declared in a project's `.claude/settings.json` or in `.claude/settings.local.json` has no effect, since Claude Code discards `mask` entries from those two files. User settings or managed settings are where a mask belongs. A second surprise arises when one scope masks a variable and another denies it: the lists from all loaded scopes are combined, and the denial wins. Both rules govern `sandbox.credentials.envVars`, the sandbox setting that is otherwise accepted in any settings file.